A recipe app's helper agent is supposed to look up nutrition data online. Its `web_search` and `web_fetch` tools are present, yet every call fails with `url_not_allowed`. The lead agent permits only cooking sites, and the helper permits only nutrition databases.

Those two lists share no domain, which explains the error. In a Claude Managed Agents multiagent session (beta), the coordinator is the agent that delegates and the roster is the set of agents it may call. A roster agent's `allowed_domains` intersects with the coordinator's allow-list. When the lists are disjoint, the web tool stays present but every call fails with `url_not_allowed`.

The fix is to keep each roster agent's allow-list inside the coordinator's. Here the developer adds the nutrition domains to the coordinator's `allowed_domains`, and the helper keeps its narrower list as a subset.